**Do I have to update Claude Code before pairing the newer models with the advisor?**

For some of them, yes. The advisor is Claude Code's deprecated feature for consulting a second model during a task, and these minimum versions apply:

* **Fable 5.2:** Claude Code v2.1.321 or later.
* **Fable 5.1:** Claude Code v2.1.257 or later.
* **Sonnet 5.5 advising an Opus 4.7 or Opus 4.8 main model:** Claude Code v2.1.287 or later.
* **Haiku 5.5, whether as the main model or as the advisor:** Claude Code v2.1.293 or later.

An update isn't enough for Fable, since Fable models also require Fable access. Separately, the advisor on Claude Platform on AWS or Claude Models on Google Cloud (Anthropic managed) needs v2.1.300 or later.